**`block.type == "text"` never matches, and `.text` blows up**

*Reading a Claude API response in Ruby. My string comparison prints nothing, and when I drop the check I get `NoMethodError`. What am I missing?*

Both symptoms come from the shape of `message.content` in the Anthropic Ruby SDK. It is an array of polymorphic block objects, meaning entries of different classes such as TextBlock, ThinkingBlock and ToolUseBlock.

Each block's `.type` is a Symbol, so comparing it with the string `"text"` fails; compare with `:text`. And `.text` works only on a TextBlock, so calling it on any other entry raises `NoMethodError`. Check the type first:

```ruby
message.content.each do |block|
  puts block.text if block.type == :text
end
```

This prints the text blocks and skips the other kinds.